Reflection worried the developer of a chess-commentary desktop client. Her release pipeline runs the Java code through a shrinker, and she had blocked out an afternoon to write rules protecting the classes that talk to Claude.

For ProGuard and R8, the Anthropic Java SDK has done that work. It does use reflection, but `anthropic-java-core` is published with a configuration file of keep rules, the instructions telling those tools what to preserve. Her app depends on `anthropic-java`, which itself depends on the core artifact, so the file is already among her dependencies.

Both tools should find and apply the published rules automatically. If that detection doesn't happen in her pipeline, she can copy the keep rules into her own configuration by hand.